Name lookups and chat search in older mobile apps are two kinds of Claude Enterprise search that carry the typed terms in the request URL. In an organization that uses a customer-managed encryption key (CMEK), those terms might be recorded in logs outside the key. Name lookups are the search boxes, on the web and in the apps, that find items such as projects, artifacts, or members by name. The older apps are Claude for iOS earlier than 1.260916 and Claude for Android earlier than 1.261123. These two kinds are examples, so other searches might behave the same way.